Anthropic does not train Claude's models on inputs or outputs from Enterprise Plan accounts that use Claude.ai or Claude Cowork. The statement comes from the CIO and IT leader FAQ in Anthropic's Claude for legal adoption roadmap, where the question "Is our data used to train Claude's models?" is answered "No." Claude.ai is the web and desktop chat product, and Claude Cowork is the desktop application.